**If I'm in the middle of a conversation in Claude Code Desktop when my local scheduled task comes due, does it jump into that conversation?**

No. Each time a local scheduled task is due, Claude Code Desktop starts a fresh session for it on your machine. That session is independent of any manual sessions you have open, so the task doesn't run inside the one you are typing in. You also don't need an open session for the task to fire.

What you do need is the app itself. Desktop checks the schedule once every minute while it is open, and that check is how it notices a task is due. The computer must be awake as well.